**Attaching a vault with `vault_ids`**

`vault_ids` (Java `vaultIds`, PHP `vaultIDs`, C# `VaultIds`, Go `VaultIDs`) takes the ID of the vault to use and is passed when a Claude Managed Agents (beta) session or deployment is created. Every secret goes in a vault, and keys stay out of system prompts, agent definitions and messages. Some agents need no vault credential for an API: if your application holds the key and runs the call itself, as with a support agent's order lookup, the agent never needs that key.